`/brand-voice:enforce-voice` is the enforcement command of Brand Voice, a Claude Cowork plugin by Tribe AI. Content such as sales emails, proposals, marketing pages and press releases is written against the company's brand guidelines from the start. According to the README, tone drift and positioning gaps get caught before they reach a prospect or investor. The request for content goes directly after the command:

```
/brand-voice:enforce-voice Write a LinkedIn post announcing our new feature
```